The Create a Message reference for the Claude API lives at `https://platform.claude.com/docs/en/api/messages/create.md`. It is the lookup page for three things a client handles: the fields of a response, the stop reasons that tell why a response ended, and the event types that arrive when a response is streamed. The `usage` object, with its cache and thinking token counts, is among the parts of the response that it describes.